Images, videos, audio and 3D content can all be created through a single creative agent listed in the Claude Marketplace. The generation is done with what the listing calls "leading generative models," and the agent is powered by Claude. It comes from fal, the generative media platform on which it is built, and goes by the name fal Agent.